An agent total that looks higher than what your Claude Code plugins supply is expected after a plugin reload, since that figure counts all agents loaded in the session whether or not a plugin provided them. The skill total is also broad: a plugin's `commands/` entries are added together with its `SKILL.md` skills. Both figures appear as `N skills` and `N agents` in the line printed by `/reload-plugins`.